**`fileSha256` for MCPB packages**

`fileSha256` is a required property in the package metadata of an MCPB entry (`"registryType": "mcpb"`) in an MCP Registry `server.json`. It holds the SHA-256 hash of the MCPB artifact hosted on a GitHub or GitLab release. The `openssl` command can compute the value. The MCP Registry is in preview, so breaking changes may come before general availability.

```bash
openssl dgst -sha256 image-processor.mcpb
```